Product design depends on applying what one knows about a specific product and brand, so Anthropic designer Nate Parrott followed his useful first HTML playground with another step. To make Claude's output match the Anthropic brand guide, he turned the fonts, colors, assets and principles behind Anthropic's products into prompts. Those prompts went into the small internal prototype he shared with his team, which later became Claude Design.